**File creation & code execution under the BAA**

File creation & code execution is a Claude Enterprise feature covered as an Eligible Service under versions of Anthropic's Business Associate Agreement (BAA) accepted after 12/2/25. The coverage has two exclusions: network access and the use of external websites. As with other Enterprise features, coverage requires that the Primary Owner has activated HIPAA compliance and accepted the BAA.